After reorganizing her repository, Elena runs her Claude Code plugin's test suite by pointing at a folder. One case comes back with no with-versus-without comparison. She passed no special flags, and the case doesn't continue a saved conversation.

With those causes ruled out, the remaining explanation in `claude plugin eval` (Claude Code v2.1.269 or later) is that no plugin was found for the case. Normally a case runs in two arms, one with the plugin loaded and one without, and the report shows `W/OUT` and `Δ`, the with-arm score minus the without-arm score. When the target is a path such as `.`, a case whose plugin Claude Code couldn't locate runs one arm by default and gets neither figure.

Evals require a plugin directory with a `plugin.json` or `.claude-plugin/plugin.json` manifest, or a skills-directory plugin, so Elena should confirm hers survived the move.